Priya leads a team of four engineers and is preparing a reading list so that each of them learns a different area of building with Claude. She needs to know how the Claude Cookbooks, Anthropic's repository of code and guides at anthropics/claude-cookbooks, are laid out. The README contains a table of recipes, and it sorts them into five categories: Capabilities, Tool Use and Integration, Third-Party Integrations, Multimodal Capabilities, and Advanced Techniques. Each category links to its guides. Summarization appears under Capabilities, the calculator notebook under Tool Use and Integration, Pinecone under Third-Party Integrations, vision under Multimodal Capabilities, and prompt caching under Advanced Techniques. With five headings and four engineers, Priya assigns one category to each person and takes the fifth herself.